**Q: Someone told me Anthropic's `k12-lesson-differentiation` skill stops working on math lessons without the Learning Commons Knowledge Graph. True?**

That's mistaken. The skill's math reference covers both cases when grounding a lesson in standards. If the Learning Commons Knowledge Graph is connected, Claude is told to use the Math section of `references/learning-commons-kg.md`. If it is not connected, Claude is told to proceed from best knowledge and add a disclaimer footer to the teacher plan. The Knowledge Graph is a Claude connector that gives access to academic standards across all 50 states and the progressions beneath them, and it is included for all teachers using Claude for Teachers.